**`anthropic_family_tier` and `is_family_default`**

`anthropic_family_tier` is an optional field on a model object in an LLM gateway's `/v1/models` response. It marks the Claude tier that the model serves, such as `sonnet` or `opus`. Claude Desktop on third-party (3P) and its sessions use the marked model whenever they need that tier, for example for a sub-agent that asks for `sonnet`, even if the user picked another model. Where several models map to one tier, `is_family_default: true` marks the one to use. Neither field applies when the app skips the `/v1/models` call.